**Questions and answers on the Rogo and Claude agents webinar**

**What is the session, and how is it offered?**
It is titled "Building Long-Running Agents for Finance with Rogo and Claude," and it is offered on demand. Anthropic and Rogo use it to explore two things: what makes long-running, event-based agents possible, and how Rogo brings such agents into real financial workflows.

**How does such an agent differ from an alert?**
According to the webinar's description, many teams still picture an agent as a watchlist alert that sends a notification. A long-running, event-based agent instead runs in the background and wakes when something happens. It then carries the work forward, and no one has to prompt it.

**Does the webinar explain how to build one?**
Yes. The build portion addresses triggers, how to keep state across sessions, tools and computer use, and the question of where a person checks in.

**Has Rogo built agents of its own?**
It has. Rogo built agents for earnings season and for manual finance workflows. The webinar goes through how it did so and includes the lessons and pitfalls.

**What does it cover about models and deployment?**
One listed topic is what recent Claude models make possible, presented alongside an explanation of what long-running, event-based agents are. Another is how to approach trust, security and rollout, together with where to start.

**Who speaks?**
The featured speakers are Nathan Wu (Applied AI, Anthropic) and Strib Walker (Head of Product, Rogo).